Only the agent should receive the swept thinking and effort settings in a tau2-bench run, and editing `src/tau2/agent/llm_agent.py` achieves that because the user simulator and judge live in different modules. `LLMAgent`, `LLMGTAgent` and `LLMSoloAgent` each spread `**self.llm_args,` into their own `generate(` call, so each must instead pass `**{**self.llm_args, **_sweep_extra_kwargs()}`, where the helper supplies the settings. One `replace_all` on `**self.llm_args,\n        )` handles the three. The ~15 Pyright diagnostics that fire (list invariance of `APICompatibleMessage` vs `Message`, Optional `actions` access) predate the edit and are unrelated to it. This is the patch described by Anthropic's eval-audit-and-sweep skill.